A mobile developer spends the afternoon chasing a layout bug, making a small edit, rerunning, and asking Claude Code about the result. Waiting for each reply slows the loop, and she would pay more per token to get answers sooner. Claude Code's fast mode is meant for this kind of interactive work, such as rapid iteration or live debugging, and trades a higher cost per token for speed. She can turn it on with the `fastMode` setting:

```json
{
  "fastMode": true
}
```

The key is a Boolean and may go in any settings file: user, project, local or managed. With `true`, fast mode is on in sessions where it's available, though on Fable 5.2 she must also run `/fast` while using that model. With `false` it stays off, and when the key is unset, the default, fast mode is off too.